**What `outputConfig(Class<T>)` validates**

`outputConfig(Class<T>)` in the Claude Java SDK runs a validation check on the JSON schema derived from the class passed to it. Structured outputs support only a subset of the JSON Schema language, and the SDK generates schemas from classes automatically to align with that subset. The check is local, so no request is sent for it. A second, remote validation takes place when the Claude API receives the request and validates the schema too.